During a planned change of the key that signs agent tokens in self-hosted Claude Managed Agents, you wait for every receiver to have the new key; after a leak, you get every receiver to drop the old one. MCP servers and gateways may not be the whole list. Each authorization server belongs on it, along with the client registration behind each `client_id` setting, whenever you use workload authorization grants. Those servers' administrators must receive every key set you publish.